**Why sandbox code sees a placeholder instead of a key**

When code in a Claude Managed Agents cloud sandbox reads a stored key and finds a placeholder, the system is working as designed. The actual value is substituted only as an HTTPS request leaves for a host the credential permits, so the model has no direct access to it. The protection fails if the receiving service returns the secret in its response, for example by echoing request headers. This substitution is how a vault's environment variable credential works. Managed Agents is in beta, and self-hosted sandboxes cannot use this credential type.